**Showing elapsed time as minutes and seconds in a Claude Code status line**

A readout in minutes and seconds needs a unit conversion, because Claude Code supplies session time to status line scripts in milliseconds. (The status line is the bar at the bottom of Claude Code that shows a script's output.) Dividing the milliseconds by 1000 yields seconds. Whole division of that result by 60 yields minutes, and modulo 60 yields the seconds that remain. The millisecond value comes from the stdin JSON field `cost.total_duration_ms`. A Python version, with `data` as the parsed JSON:

```python
duration_ms = data.get('cost', {}).get('total_duration_ms', 0) or 0
duration_sec = duration_ms // 1000
mins, secs = duration_sec // 60, duration_sec % 60
```